A platform engineer at a logistics company runs an in-house proxy for model traffic, and finance asks what each developer spends on Claude Code. The requests reach her proxy through the company's Claude apps gateway, and she has no way to tell whose they are.

The Claude apps gateway can identify the sender for her. In `gateway.yaml`, the `upstreams` list says where inference goes, and a `provider: anthropic` upstream can set its `base_url` to a proxy she runs in place of the Anthropic API. Adding `forward_user_identity: true` to that upstream tells the proxy which developer sent each request, so the proxy can attribute spend per developer. The setting defaults to `false` and requires a gateway running Claude Code v2.1.233 or later. It belongs only on a proxy she operates, because the gateway sends developer emails to whatever server `base_url` names.